"We set 20 seconds, so why did the spinner run for about a minute?" asks the product manager of a used-textbook marketplace whose listing writer calls Claude.

The Anthropic TypeScript SDK measures `timeout` against each attempt separately, not against the call as a whole. When an attempt runs over, the SDK retries, twice by default, so three 20-second attempts plus the waits between them can pass before anything is thrown. Only when the final attempt also times out does the code see `APIConnectionTimeoutError`. That class is a subclass of `APIConnectionError`, so a handler written for connection errors catches it as well.

If the listing writer should give up after a single try, retries can be turned off with `maxRetries`:

```typescript
const client = new Anthropic({
  timeout: 20 * 1000,
  maxRetries: 0
});
```